A genealogy hobbyist has a Python chat tool that helps relatives trace family trees. To try Claude's experimental context editing, he was about to paste a header string into the networking layer himself.

The Claude Python SDK makes that unnecessary. Its `client.beta` namespace is meant for calls with beta features enabled, and `client.beta.messages.create(...)` accepts a `betas` list. The SDK turns the list into the `anthropic-beta` header. The context editing beta is named `context-management-2025-06-27`:

```python
client = Anthropic()

response = client.beta.messages.create(
    model="claude-opus-5-6",
    max_tokens=1024,
    messages=[{"role": "user", "content": "Hello, Claude"}],
    betas=["context-management-2025-06-27"],
)

print(response.content)
```

The request goes to `claude-opus-5-6` with a limit of 1024 output tokens. `betas` is a list even for one name, and further names are added as more elements. As with every beta, context editing is experimental and may see breaking changes with notice.